**Q: Which ElevenLabs call, model and audio format does the Claude Cookbook voice assistant use for each sentence Claude writes? I'm on the free tier.**

The Python notebook "Low latency voice assistant with ElevenLabs" synthesizes each complete sentence of Claude's streamed reply with `elevenlabs_client.text_to_speech.stream`. The text-to-speech model is `eleven_turbo_v2_5`, and the output format is `mp3_44100_128`, which the notebook labels as the free tier format.

```python
audio_gen = elevenlabs_client.text_to_speech.stream(
    voice_id=VOICE_ID,
    output_format="mp3_44100_128",  # Free tier format
    text=complete_sentence,
    model_id="eleven_turbo_v2_5",
)
```

Here `elevenlabs_client` is an `elevenlabs.ElevenLabs` client, `VOICE_ID` holds the ID of the selected ElevenLabs voice, and `complete_sentence` is one stripped sentence taken from Claude's reply. Iterating over `audio_gen` yields the audio chunks for that sentence.